**Q: As Keycloak admin, do I need to know when the operator upgrades our self-hosted Claude Managed Agents deployment? Seems like their side only.**

Ask the operator to tell you before an upgrade. Your realm depends on two values in the deployment's workload authorization grants, and if either gets a new value, grants fail until you update Keycloak.

- **`sub`:** each agent's Keycloak user is linked to the identity provider with the grant's `sub` as **User ID**. A new `sub` means updating those links.
- **`platform`:** the client profile's `jwt-claim-enforcer` executor limits this claim to `managed_agents`. A new `platform` value means updating the profile.

Repeat the realm's tests after any upgrade as well, while no agent is working.